95th percentile response time and cost per classification are two key metrics for evaluating a classifier built on Claude. The first covers speed and the second covers cost. The evaluation answers in the Claude Cookbook guide "Retrieval augmented generation" (July 2, 2024) identify the pair: the reference answer specified these two, and the generated answer included both along with supplementary measures such as F1 score and consistency.